**Which Publishing setting applied when an item was submitted**

An organization's Publishing setting, such as Requires review or Open, is captured on each submission record for the organization library. To learn which setting was in force when a member submitted a skill or plugin, look up the `org_library_submission_created` record in Anthropic's Compliance API feed (`GET /v1/compliance/activities`). Requires review appears there as "review" and Open appears as "open"; "off" and "unspecified" are also allowed by the enum. The field that carries this value is `publish_policy`.